A script that Tomasz wrote for his marketing agency crashes on one Slack channel. It reads where each Claude setting comes from and then looks for an identifier to print, but this entry has none:

```json
{"type": "slack_default"}
```

Nothing is missing. In the beta Claude Tag API, a Slack channel object has a `sources` object that names the settings level behind each setting. A source with `type: "slack_default"` (`BetaClaudeTagSlackDefaultSettingSource`) says the value comes from the organization's Slack defaults. Those defaults have no identifier, so `type` is the only field the source carries.

The fix is to branch on `type` first. A `slack_channel` source holds `slack_channel_id`, and a `slack_workspace` source holds `slack_workspace_id`, so the script can print those. For `slack_default`, it prints a fixed label such as "organization Slack defaults" and looks for no further field.